**Shelving an environment from a gcloud shell**

Samir builds internal tools at a logistics firm that reaches Claude through Google Cloud (Anthropic managed). He wants to take a finished pilot's environment out of use and cannot work out where his project and workspace belong in the request.

On this platform, the Claude API's beta Archive Environment call puts both values in the URL path, ahead of `/invoke/v1/environments/$ENVIRONMENT_ID/archive`, and authenticates with an access token printed by gcloud:

```bash
curl https://claude.googleapis.com/v1/projects/$ANTHROPIC_GOOGLE_CLOUD_PROJECT/locations/global/workspaces/$ANTHROPIC_GOOGLE_CLOUD_WORKSPACE_ID/invoke/v1/environments/$ENVIRONMENT_ID/archive \
    -X POST \
    -H 'Content-Length: 0' \
    -H 'anthropic-version: 2026-10-21' \
    -H 'anthropic-beta: managed-agents-2026-04-01' \
    -H "Authorization: Bearer $(gcloud auth application-default print-access-token)"
```

The host is `claude.googleapis.com` and the location segment is `global`. Samir sets the project, workspace ID and environment ID variables, and the `gcloud auth application-default print-access-token` command supplies the Bearer token. After archiving, the environment cannot be used to create new sessions.